**An empty-body checksum in a signed upload URL**

If a signed URL that an MCP connector gives Claude for a file upload contains `x-amz-checksum-crc32=AAAAAA%3D%3D` in its query, that parameter describes the checksum of an empty body. Developers building uploads with the experimental MCP extension `io.modelcontextprotocol/files` correct this on the storage side. They create the storage's JavaScript client with the setting `requestChecksumCalculation` given the value `"WHEN_REQUIRED"`.